The "Single loop plan" for the support-desk example in anthropics/single-agent-loop-kit assigns every agent one verdict: main, merge, fold, as-tool or keep. Each row also carries a one-sentence reason, evidence drawn from code lines or traces, and a confidence level. Two status boxes are ticked in the plan. One records that the verdicts were agreed with the person at the end of step 0, and the other that the main eval was agreed and the baseline measured at the end of step 1. A new session picks up at the first unticked status box, then at the first unticked worklist item.